A slightly higher input token count is expected after a JSON schema is added to a Claude API request through `output_config.format`. The added tokens are charged like those of an ordinary system prompt. They come from the extra system prompt that structured outputs supply to Claude automatically in order to describe the format that the response has to take.